**`/resume` improvements in 2.1.116 and 2.1.117**

`/resume`, the Claude Code command for picking up an earlier session, was improved in two releases. Version 2.1.116 made it significantly faster on large sessions, by up to 67% on sessions of 40MB and more according to Anthropic's changelog. Version 2.1.117 then had it offer to summarize stale, large sessions before re-reading them, matching what the `--resume` flag already did.